**Q: Am I remembering right that IG Group said its AI investment paid for itself in about a quarter?**

Yes. Olga Pirog, Global Head of Data and AI Transformation at IG Group, the online trading and financial services firm, said the company achieved full ROI (return on investment) within the first three months. She credited three sources: productivity improvements, speed-to-market gains and agency cost reductions. Pirog added, "In some use cases, productivity increased by 100%, beyond my wildest expectations." That doubling applies to some use cases, not to all of IG Group's work. Her statement is quoted in Anthropic's guide "Claude for the financial industry."